Walt coordinates volunteers at a food bank and tracks spending on scraps of paper. He'd like a proper spreadsheet from Claude but expects to need special commands.

No commands are involved. When code execution and file creation is enabled, he describes the need in a message, for example "Create an Excel spreadsheet to track monthly expenses" or "Convert this document into a PowerPoint presentation." Claude generates the file, and he downloads it from the conversation.

Starting with simple tasks helps him learn what Claude can do before moving to more complex workflows. Specific requests help as well, so Walt should describe the structure, content and formatting he wants, such as which columns the expense sheet needs. He may still have to review and refine the output to meet his exact requirements.